**Q: Do I have to publish my Claude Code plugin somewhere just so two coworkers can try it?**

No. To share a Claude Code plugin with a few people, hand them the plugin's directory or a `.zip` archive of it. Nothing needs to be published. Your coworkers can start Claude Code with the `--plugin-dir` flag, which accepts either form and loads the plugin for that one session without installing it:

```bash
claude --plugin-dir ./my-first-plugin
```

With an archive, they pass the path of the `.zip` file in place of the directory. Direct sharing is the option meant for a few recipients. If you want teammates to install the plugin by name and receive your updates, list it in your own marketplace instead.